**Q: Where do the colors come from when Claude charts something with the claude-tag-data-viz graphing skill and I haven't specified any?**

The graphing skill in Anthropic's claude-tag-data-viz plugin tells Claude to infer them from context. Claude is to check the conversation and its memory for design indicators such as a tailwind config, CSS variables or brand guidelines. It is also to consider what the data means, for example red or amber for errors and green for success. The background of the chart's destination goes to the chartkit function `theme(bg=...)`, and brand colors go to `palette(base=...)` or are used directly. The skill says to fall back to the default colors only when nothing can be inferred.